**`invalid_grant` and the two checks before relinking**

`invalid_grant` on a Linked billing token refresh (Claude Platform OAuth, beta) means the customer's refresh token can't be used now. The response doesn't say why. Stop refreshing that customer, and hold off on linking them again until you have answered two questions:

1. Is the customer's organization suspended?
2. Did every customer's refresh get `invalid_grant` at the same time?

A yes to the second points to a cause on your app's side, such as an archived workspace.